**Opening lines of the coverage prompt for Claude Sonnet 5**

The recommended coverage prompt for code review with Claude Sonnet 5 starts by asking for everything and postponing any filtering:

```text
Report every issue you find, including ones you are uncertain about or consider low-severity. Do not filter for importance or confidence at this stage - a separate verification step will do that.
```

The first sentence names two kinds of findings to include, uncertain ones and low-severity ones. The second rules out two filters, importance and confidence, and assigns that work to a verification step.